Until someone deletes it, the transcript of an agent session remains stored, because Claude Managed Agents (beta) treats each session as a stateful resource. Two eligibility limits apply to the product as well. It cannot currently be covered by a HIPAA Business Associate Agreement, known as a BAA. It also falls outside Zero Data Retention, abbreviated ZDR, unless you run self-hosted Managed Agents under Legacy ZDR.